An inventory agent for a warehouse calls tools to look up stock and place orders. Its developer assumed that every response opens with Claude's reasoning, so the code skips the first content block and reads the second. The agent crashes now and then, usually after a simple stock lookup.

That assumption fails under Claude's adaptive thinking, which starts over for every request. In a tool loop, Claude can think before the first call, after any tool result, or not at all. A thinking block, the content block holding reasoning, may be present in one response and absent in the next.

The application has to handle both cases. In the Python SDK, checking each block's type when reading text avoids depending on position:

```python
for block in response.content:
    if block.type == "text":
        print(block.text)
```

This loop works whether or not `response`, the Messages API result, includes thinking.